An engineer designing a long automated research process has to decide which step deserves the most capable model. Balyasny Asset Management answers this for BAMAgent, its internal platform for deploying agents into approved enterprise workflows: Claude Fable 5 is the preferred model for the planning and analysis stages. Chief AI Officer Charlie Flanagan gave the reason in an interview Anthropic published on September 17, 2026. A mistake at those stages flows through every deliverable that follows. The firm therefore wants the strongest available model deciding how to break down a problem, which evidence matters, and how to reconcile conflicting signals. Flanagan said this is what lets the agent work like a capable coworker.